After weeks of re-explaining his recipe-costing method to Claude, a catering chef has written it up as a folder that follows the skill structure. A custom skill teaches Claude a person's specific workflow, and skills require code execution to be enabled. He now needs to get the folder into Claude.

1. Package the skill folder as a ZIP file.
2. Click "Plugins" in the sidebar, or go to claude.ai/plugins.
3. Click "Add," then select "Upload plugin."
4. Upload the ZIP file containing the skill folder.

The skill then appears under Your plugins.

His sidebar may still show Customize. In that case he goes to Customize > Skills, clicks the "+" button, clicks "+ Create skill," and selects "Upload a skill."